Where should the line between a high-trust and a low-trust agent be drawn? Consider an agent that summarizes untrusted webpages and another that updates order records, both built with Claude Managed Agents (beta) on Claude Models on Google Cloud (Anthropic managed). Giving each its own workspace inside a shared project leaves a gap, since any IAM role there spans both workspaces. The line has to enclose each workload together with its vault of credentials, and on this platform the container that draws it is a separate Google Cloud project.